**A detour through a different model and back again**

Turns one to five of a chat run on Claude Sonnet 5.6, turn six is routed to Claude Sonnet 5.5, and turn seven returns. On turn six, the earlier reasoning is unavailable, since Claude Sonnet 5.5 can't read it. On turn seven, Claude Sonnet 5.6 can read its own reasoning from the first five turns again, given that the application kept sending the full history. Had turn six gone to Claude Opus 5.6, the reasoning would have carried over, because no other model accepts Claude Sonnet 5.6's thinking blocks.